The time chart, as defined in the charts reference of Anthropic's claude-tag-oncall plugin, shows where the wall-clock of one thing went. It applies to a single subject with an id and a timeline: a job, a build, a deploy, a stuck pipeline or a single slow request. Its answer consists of a verdict plus three kinds of chart, namely an overview, zooms, and a final "where the time went" breakdown.